**What is the CLAUDE.md Management plugin I keep seeing in the Claude marketplace?**

CLAUDE.md Management is a plugin that provides tools to maintain and improve CLAUDE.md files, the files that hold project memory for Claude in a codebase. Its listing is at claude.com/marketplace/plugins/claude-md-management. The listing describes three jobs: auditing the quality of CLAUDE.md files, capturing what was learned during a session, and keeping project memory current. Two tools do this work. The claude-md-improver skill handles the audit, and the `/revise-claude-md` command captures session learnings and suggests updates to the right file.